Ingrid has added the Events extension to her Model Context Protocol (MCP) server and wants to watch occurrences arrive. She connects with the MCP Inspector's TUI client, the Inspector's terminal interface, but finds no tab for it.

The Events tab needs two things: a connected server that offers the Events extension, and a modern-era connection. The second requirement exists because the extension is available only on the 2026-07-28 protocol and later. Ingrid sets `protocolEra: "modern"` on the server's entry and connects.

The Events tab (key `e`) then lists the server's event types and lets her subscribe by poll or push. For each subscription she can read its status and its occurrence log. One keyboard detail matters: while the Info pane is focused, `e` edits roots instead of switching to Events.